**Timeline for hosting an Agent Battle session**

Agent Battle is Anthropic's workshop demo (anthropics/cwc-workshops) in which Claude Managed Agents drive Minecraft bots. A host's work centers on its event server.

**Before deploying.** The server can be tried locally:

```bash
cd event && npm install && node server.mjs
node test/smoke.mjs
```

The cast view appears at http://localhost:8888 and the admin panel at http://localhost:8888/admin, with open access when no keys are set. The second command runs the full API, relay and MCP test suite.

**After a Fly.io deployment.** The host writes `EVENT_URL='https://<app-name>.fly.dev'` into the repo's `.env.event`, adds `WORKSHOP_KEY` there as `LEADERBOARD_KEY` for participants, and pushes. `ADMIN_KEY` remains with the presenter. The URL is permanent, and the board snapshot is stored on the volume.

**As the room fills.** The cast view at `/` goes on the projector, showing the leaderboard, bot chat and how-to-join panel. Behind it, `/api/*` handles achievements, costs and narration, and `/healthz` is the liveness probe. The presenter signs in to `<EVENT_URL>/admin` with `ADMIN_KEY`, where the Connected bots table shows live who is actually up.

**At GO.** Open window starts scoring; scores count only while the window is open.

**Before anything risky.** Download backup saves the board, and Restore brings it back if needed.

**In an emergency.** The `host.sh` script can run the server on the current machine behind a cloudflared quick-tunnel, with no cloud account. Its URL changes if the tunnel dies, so it is only for practice or a day-of fallback.

**At the prize ceremony.** Close window freezes the board.

**Between cohorts or sessions.** Reset board clears the way for the next group. None of the admin-panel steps requires shell access or a redeploy.